**I thought a single managed key in Claude Desktop covered both the Chat tab and advanced file analysis. Is that right?**

No, each has its own boolean key, and they arrived in different releases. `chatTabEnabled`, which allows the Chat tab, came in Claude Desktop v1.13576.0 (2026-06-16). `chatAdvancedFileAnalysisEnabled`, for advanced file analysis, followed in v1.14271.0 (2026-06-18). Those are the MDM names for plist or registry deployment.

In JSON for local-file or bootstrap remote configuration, both sit under `chatSurface`:

```json
{
  "chatSurface": {
    "enabled": true,
    "advancedFileAnalysis": true
  }
}
```

Release v1.21459.0 (2026-07-14) took both out of Beta and made them generally available. Availability and defaults did not change then, and both remained opt-in.